A customer success manager has a list of follow-ups and account reviews that she always meant to do and never reached. When her company brings in an AI assistant, she wonders whether it will hand her new duties or simply let her get to the old ones.

Joe Tustin, Principal Technologist for Applied AI at Cyera, described what employees there are finding with Claude. In a Q&A on claude.com he said, "People are finding it's not that it was never part of their job, but that they never had time to do that part of their job." In his account, the tasks were already theirs and the missing piece was time.

Tustin added an opinion about enjoyment: he thinks people are enjoying it a lot more once they reach the point of creating things because they're having fun.